# Certificate trust in the Tunnels API

A tunnel in the Tunnels API of the Claude API carries its own list of trusted certificate authorities. A certificate authority, or CA, is the party whose certificate is used to check other certificates. You add one to a tunnel by calling `POST /v1/tunnels/{tunnel_id}/certificates`, the Create Tunnel Certificate endpoint, which registers the CA's public certificate.

The registered CA has a specific job. Anthropic verifies the gateway's server certificate against this CA when it terminates the inner TLS session. Two certificates are therefore involved: the server certificate that belongs to the gateway is the one being checked, and the CA certificate on the tunnel is the one that it is checked against.

The certificates that still count form the tunnel's trusted set, and that set is small. No tunnel holds more than two non-archived certificates. The limit is stated in terms of non-archived certificates, so the archive status of each one matters. Each certificate is represented by a `BetaTunnelCertificate` object, and its `archived_at` field reports that status. A null value means that the certificate remains in the trusted set. Otherwise the field holds an RFC 3339 datetime string recording when the certificate was archived.

All of this is research-preview functionality. Calls need the header `anthropic-beta: mcp-tunnels-2026-06-22`, and the API may change with no deprecation period. The Tunnels API, whose paths begin with `/v1/tunnels`, is the successor to the Admin API endpoints at `/v1/organizations/tunnels`. Those older endpoints have been superseded, although they stay available during a migration window.